**Claude Code in Salesforce Engineering**

Anthropic's case study of Salesforce, originally published Oct 26 2026, describes a company that took up AI early and on several fronts. Salesforce rebuilt how it develops software with Claude Code, extended Claude to teams outside engineering, and launched Agentforce, which helps organizations build, deploy, and govern trusted AI agents. The engineering change is the one the study measures most closely.

Salesforce made Claude Code the primary AI agent across its engineering organization. The reason given in the case study is Claude Code's ability to reason reliably over the company's enormous codebase.

Three kinds of result were reported. The first concerns volume. A pull request is a proposed code change submitted for merging, and the number merged per Salesforce developer rose 79% over the year before publication. According to the study, that lifted effective output per developer 151% year over year.

The second result comes from a single project. One product team had 33 API endpoints to migrate and estimated the job at 231 person-days. Using a Claude-based rule framework, the team finished in 13 days, which Anthropic's study summarized as 18x faster.

The third concerns quality. The case study reported that quality improved together with productivity: incidents fell 5% during a period when pull request volume was climbing.